A Java application that needs to send messages to Claude through Amazon Bedrock's `bedrock-mantle` endpoint keeps the `AnthropicOkHttpClient` builder and supplies a Bedrock backend to it. The request is a `MessageCreateParams` whose model ID carries the `anthropic.` prefix. The backend that makes this work is `com.anthropic.bedrock.backends.BedrockMantleBackend`, created with `fromEnv()`. This program prints the first text block that Claude Opus 5.5 returns.

```java
import com.anthropic.bedrock.backends.BedrockMantleBackend;
import com.anthropic.client.AnthropicClient;
import com.anthropic.client.okhttp.AnthropicOkHttpClient;
import com.anthropic.models.messages.ContentBlock;
import com.anthropic.models.messages.Message;
import com.anthropic.models.messages.MessageCreateParams;

void main() {
    AnthropicClient client = AnthropicOkHttpClient.builder()
        .backend(BedrockMantleBackend.fromEnv())
        .build();

    MessageCreateParams params = MessageCreateParams.builder()
        .model("anthropic.claude-opus-5-5")
        .maxTokens(1024)
        .addUserMessage("Name three uses for a queue.")
        .build();

    Message reply = client.messages().create(params);
    reply.content().stream()
        .filter(ContentBlock::isText)
        .findFirst()
        .ifPresent(block -> IO.println(block.asText().text()));
}
```